Lena does quality assurance for a small agency and has been asked to check a patch to a PHP library before her team submits it. She wants to run the project's tests and needs to know what has to be in place first.

In anthropics/anthropic-sdk-php, the repository for the Anthropic SDK for PHP, most tests require a mock server, which is a stand-in for the real API. CONTRIBUTING.md says to set it up against the OpenAPI spec, the file that describes the API, and points to Prism (stoplightio/prism) for this. Lena starts the mock server, replacing the placeholder path with the location of her spec file:

```sh
$ npx prism mock path/to/your/openapi.yml
```

Then she runs the tests:

```sh
$ ./scripts/test
```

The requirement applies to most of the tests, so she sets up Prism before relying on a test run.